Folding subagents into one loop removes the code and rules that only connected them. In the support-desk app of anthropics/single-agent-loop-kit, three agents each wrap `get_order`, tools are owned per agent through `TOOLS_BY_AGENT`, and the router briefs every specialist, then stitches the summaries together. Those pieces go, along with the `delegate` tool, its agent enum and its dispatch, plus ordering rules whose sole use is passing context. `run_subagent` goes when diagnostics is its only caller. The as-tool run's `PLAN.md` of 2026-10-09 groups all of this under the name glue.